Ten seconds is the default time a Claude Code hook gets to supply replacement text for a batch of streamed assistant lines. If it times out or fails, the lines appear as Claude wrote them. A slow handler holds up the output, because in the terminal Claude Code waits on the hook before displaying every batch, so the handler should be kept fast. These timing rules are those of the `MessageDisplay` event.